By default, a remote session transcript from the Claude Enterprise Compliance API shows at most 10,000 bytes of each tool input and each tool result. The largest amount the server allows is about 1 MiB per string, requested with `-1`. Sending `0` does not remove the cap; the call fails with 400 Bad Request. Tool inputs are governed by `tool_use_input_max_bytes`, and tool results by `tool_result_max_bytes`.